`budget`, written `Budget` in C# and Go, optionally places a hard ceiling on the list cost of a Claude Managed Agents (beta) session. List cost is everything the session consumes, priced at public list rates. Once the running total reaches the budget's `max_list_cost`, the session issues no new model requests. Enforcement happens between model requests, which means the request that crosses the cap is completed first. The final list cost can end up a fraction past the cap as a result.